# Questions administrators ask about Claude Code's `settings-hipaa.json`

These answers follow the README for the HIPAA settings example in the anthropics/claude-code repository. The file is a sample deployed as `managed-settings.json`.

**`curl -I` reaches our Git host, so why does `git` fail on a private repository?**
A command such as the one below, with your host in place of the placeholder, gets an HTTP response because the host is in `sandbox.network.allowedDomains`.

```
curl -I https://github.example.com
```

That result demonstrates reach and nothing more. Sandboxed commands can't see SSH keys, `~/.git-credentials`, `~/.netrc`, the GitHub token variables, or the `gh` configuration, because the file hides them, so sign-in can still fail.

**Why do Bash commands run without asking the developer?**
While `sandbox.autoAllowBashIfSandboxed` stays at its default of `true`, sandboxed Bash commands run with no prompt, except in the cases documented for auto-allow mode. For those commands the sandbox is the control. Set the key to `false` if your policy requires a person to approve each command.

**Why does `classifyAllShell` seem to do nothing?**
In this sample it changes nothing until your organization adds managed allow rules.

**Does `forceLoginOrgUUID` restrict every kind of sign-in?**
No. The key, which holds your organization ID, checks claude.ai sign-ins only and does not cover Claude Console sign-ins. The README therefore advises against giving developers Claude Console access.